**Timeout, retry, `invalid_grant`, and the customer isn't linked anywhere I look. Is it worth trying the code a third time?**

No, that authorization code won't help you now. For Linked billing, the beta Claude Platform OAuth feature that bills Claude API requests to a customer's Claude organization, the recovery here is to start over from the pushed authorization request, the request that opens the approval flow. The customer approves your app again, `auth.claude.com` redirects the browser with a new code, and your back end exchanges it at once, since codes expire after 5 minutes. This restart is for the case where you have confirmed that the customer isn't linked. A customer who did get linked needs different handling, which depends on the scopes you requested.